A streamed event can reach Claude Code damaged, with data that isn't valid JSON, with its content absent, or with content that conflicts with the event's type. An event can also target a content block that is already finished. In the incomplete-response notice, Claude Code labels both cases `The response stream was malformed`. When an event is lost in transit and a later one refers to the missing content, the label is `Part of the response never arrived`. Versions before v2.1.281 ended that lost-event turn with `API Error: Content block not found`.